**What's a healthy cache hit rate for a Claude agent loop? Mine reads about 70% of input from cache.**

That is low enough to investigate. When the share of input read from Claude's prompt cache falls under roughly 80%, look for something that is breaking the cache.

For comparison, Anthropic examined a full day of real traffic. The median agent loop read 84% of its input from the cache, and the best 10% of loops, whether coding or not, reached 94% or higher. Once a well-built loop is deep into a task, less than 1% of its input is billed at full price. At 70%, you sit beneath both the median and the warning line.